**Citations on the Claude API: which part is my job?**

*Quick one. What do I do, and what does the platform do?*

The work splits into three stages, and only the first is yours.

1. **You provide documents.** Include PDFs, plain text or custom content documents in the request and set `citations.enabled=true` on each one.
2. **The API processes them.** It "chunks" the contents, which defines the smallest unit a citation can cover. PDFs and plain text are chunked into sentences, while custom content blocks are used as they are.
3. **Claude responds with citations.** The response might hold several text blocks, each able to carry a claim and a list of citations pointing to locations in your documents.